**Q: I'm new to running our Claude Console organization. People are joining next week and I don't know yet who'll be writing code. What role should I start them on?**

Start them as `user`. That organization role grants Console and playground access without API keys, and the recommended practice is to invite new members with it and promote them when they need more.

With the Admin API in the Anthropic Python SDK (`anthropic>=1.1.0`), using a client with admin credentials:

```python
invite = client.beta.organization.invites.create(
    email="teammate@example.com", role="user"
)
```

After the person accepts, they appear in `users.list()`. Take their user record, `teammate`, and promote them:

```python
client.beta.organization.users.update(teammate.id, role="developer")
```

The `admin` role is an exception, since it can only be granted in the Console.